**Q: I always tell staff to relaunch Claude Desktop after I change the allowed folders. Is that still necessary?**

Only sometimes. From Claude Desktop v20.12914.0 (2026-12-31), a folder added to the managed setting `allowedWorkspaceFolders` worked without an app restart. A restart is still needed if the added folder is read-only, if it is selected by default, or if another changed setting needs one. Removing a folder also still needs a restart.

That release dropped the restart in one more case: setting `artifactsDesignEnabled` or `artifactsSlidesEnabled` to `false` from a configuration server or the Enterprise Admin Console reached running apps directly.